**Worked example: reading a data room with Intralinks DealCentre AI**

Suppose an analyst on an acquisition has added Intralinks DealCentre AI, an MCP (Model Context Protocol) server from the Claude marketplace, and wants to get oriented in the deal's data room, the folder-based collection of its documents. The session could run in four steps.

**Step 1: find the deal.** The analyst asks Claude which deals are available. The server can list deal records, and it can inspect the one the analyst picks.

**Step 2: locate the material.** Next comes a request to see how the data room is laid out. Browsing the folder structure and searching it are both supported, so the analyst can walk through the folders or look for a particular item.

**Step 3: size up a document.** Before reading a long file, the analyst asks for its AI-generated insights. The kinds the server can pull include classification, summaries, keywords and redaction detection.

**Step 4: ask a question.** The analyst types a question in ordinary language, and the "Ask Link" AI tool handles it. Ask Link uses only the deal's own documents as source material, and its answers carry citations back to the underlying files, which gives the analyst a way to check them.

Now suppose the analyst's access to one of those documents is revoked midway through the session. According to the Intralinks listing, a changed or revoked permission is reflected immediately in what the tools can return. The listing explains that there is no separate copy or cache of permissions from which the connector could serve stale data.